**The `tool_addition` block**

`tool_addition` is a block that carries a tool definition inside a mid-conversation system message (an appended `{"role": "system"}` message) on the Claude Messages API. It either adds a tool or changes an existing tool's definition, with no edit to the top-level `tools` array. The feature is in beta: requests need the `inline-tools-2026-09-15` beta header and a platform that accepts it, along with a model that supports mid-conversation system messages. The block is meant to keep the prompt cache matching, though certain cases still cause a cache miss.